A lab technician made her Python Model Context Protocol (MCP) server reachable from other machines by changing only the listening address. It works, and that hides a gap: the MCP Python SDK checks neither the `Host` nor the `Origin` header if `host` changes and the transport security settings are left out.

She should pass both `host` and a `TransportSecuritySettings` object, as `transport_security`, to `mcp.run`. The class is imported like this:

```python
from mcp.server.transport_security import TransportSecuritySettings
```

On that object she sets `allowed_hosts` and `allowed_origins`, following these rules:

- A host must match the `Host` header exactly, including the port if it has one, such as `lab.example.com:8443`.
- An origin must include its scheme, such as `https://app.example.com`.
- An entry ending in `:*`, such as `lab.example.com:*`, accepts any port.

Clients must still reach the server over HTTPS.